Imagine that both web tools of a Claude Managed Agents agent have `allowed_domains` set to `["arxiv.org"]`, and the agent goes after `example.com`. A `web_search` call raises no error for that host; results from it are simply left out. A `web_fetch` call for a page on it does fail, and the agent receives the failure as an error result. In the session's events this appears as `agent.tool_result` with `is_error: true`, and the content names the reason as `url_not_allowed`.